**Q: New to this. I retrieve a long contract once, then fire off fifty separate questions about it to the Claude API. Can the contract part be reused somehow?**

Yes, with prompt caching. Split the user message into two text blocks, with the fixed material first and the question second. Then set `cache_control`, the marker that defines a cache breakpoint, on the fixed block only:

```json
"messages": [{"role": "user", "content": [
  {"type": "text", "text": "<shared context>", "cache_control": {"type": "ephemeral"}},
  {"type": "text", "text": "<varying question>"}
]}]
```

The contract goes in `<shared context>` and must be byte-identical each time, since caching is a prefix match. This layout suits any large fixed preamble, including few-shot examples or instructions. Leave the question unmarked: with the breakpoint at the end of the whole prompt, every request would write a separate entry that is never read.